**We want one person to handle asking for higher rate limits. What's the checklist?**

On Claude Platform on AWS, that person needs three things beyond signing in to the Claude Console:

1. `ListAccountRateLimitIncreaseRequests`, which authorizes seeing the **Request higher limits** button on the **Rate limits** page.
2. `CreateAccountRateLimitIncreaseRequest`, which authorizes sending the request.
3. The Admin role in the Claude Console, which the button also requires.

The **Rate limits** page treats its two functions differently. Viewing the limits bypasses IAM action checks, while requesting higher ones is checked by IAM. A teammate who can read the current numbers therefore can't necessarily ask for more. Both actions are account-scoped, so grant them with `Resource: "*"`.